**First week with the Claude TypeScript SDK. I tried guessing a camelCase property for cached tokens. What's the real name?**

It is snake_case: `response.usage.cache_read_input_tokens`. That value is the number of tokens the Claude API served from the prompt cache for the request.

```typescript
console.log(response.usage.cache_read_input_tokens);
```

The same accessor applies in the Claude SDKs for Python, TypeScript, Ruby and Rust, so logging code reads alike across those four languages. Other SDKs, namely Go, C#, Java and PHP, use camel or Pascal case names instead. If the number stays at zero across repeated requests with identical prefixes, something is silently changing the prompt and preventing cache hits.